**Q: If I think the AI is only agreeing with me, is better prompting my only fix?**

No. Two of the tactics Anthropic recommends for suspected sycophancy happen outside the conversation. Sycophancy is an AI model giving the response it expects you to approve of instead of the true or helpful one. One tactic is to cross-reference the information with trustworthy sources. The other is to step back from using AI and ask a person you trust. These sit alongside in-chat tactics for Claude or another AI model, such as rephrasing a question or prompting for counterarguments. Like those, the outside checks are not foolproof.